The workspace-level rules for Access Transparency (the Compliance API record of Anthropic personnel's access to your data) govern companies that offer Enterprise Frontier Safeguards (EFS) to their customers. They cover three platforms: Claude Platform, Claude Platform on AWS, and Claude Models on Google Cloud (Anthropic managed). Wherever they differ from the general Access Transparency rules, or from the Check Access Transparency part of the EFS guide, the workspace-level rules replace the others.